Kenji left an agency to work on his own, and his first prospect wants a written plan that combines search ranking work, an email newsletter and a small advertising budget. He has the strategy in his head and needs help getting it into a proposal.

For this kind of pitch, the Proposal & eSign Proposals plugin by Automations.app includes a component called `marketing-proposals`. The plugin's page in the Claude marketplace says that it writes marketing proposals for paid ads, SEO, CRO, social, PR, email, copywriting, and content programs. Kenji's three services map to SEO, email and paid ads on that list. Should the prospect add social posts, press work or an ongoing content program, those requests stay within what `marketing-proposals` is described as writing.